**Checking Claude's edits line by line before a commit**

Yuki builds an inventory app for her family's shop. Claude has just edited several files, and she wants to see exactly what changed before committing. One line in particular worries her, and describing its location in a chat message feels clumsy.

The diff view in Claude Code Desktop, the Code tab of the Claude desktop app, handles both needs. After Claude edits files, an indicator such as `+12 -1` appears. Clicking it opens the diff view, which shows the modifications so she can review them file by file. She can comment on specific lines there, for instance noting that a price should not be rounded. Claude reads her comments and revises the code, and she commits once she is satisfied. A Pro, Max, Ultra, Team, or Enterprise subscription is required for the Code tab.